To lay out a project for the example Zoom Video SDK bot on Linux, place files where the build looks for them:

```cmake
include_directories(
    ${CMAKE_SOURCE_DIR}/include
    ${CMAKE_SOURCE_DIR}/include/zoom_video_sdk
    ${GLIB_INCLUDE_DIRS}
)

link_directories(${CMAKE_SOURCE_DIR}/lib/zoom_video_sdk)

set(SOURCES 
    src/main.cpp
    src/BotDelegate.cpp
)
```

The finished program lands in `${CMAKE_SOURCE_DIR}/bin`, with `BUILD_RPATH` and `INSTALL_RPATH` each set to `${CMAKE_SOURCE_DIR}/lib/zoom_video_sdk`. These paths come from the CMake build for `ZoomVideoSDKBot`, the project in the Session Join Pattern example of the partner-built Zoom plugin in anthropics/knowledge-work-plugins.